A consultant builds museum audio-guide backends for several clients, each with a separate AWS account. He once applied changes to the wrong client, so he now runs a shell script that prints the current account number before every Terraform run.

For Claude Platform on AWS (`platform = "aws"`), the Anthropic Terraform provider makes that check itself. It signs requests with AWS credentials, taken from the default AWS credential provider chain or from the AWS profile named in `aws_profile`. It stops unless those credentials belong to the account in `aws_account_id`.

```hcl
provider "anthropic" {
  platform       = "aws"
  aws_region     = "us-west-2"
  aws_account_id = "123456789012"
  workspace_id   = "wrkspc_01AbCdEf23GhIj"
  aws_profile    = "museum-client"
}
```

If the `museum-client` profile points at any account other than `123456789012`, the provider stops. Matching the account is only one condition: the credentials also need the IAM policy permissions that Claude Platform on AWS requires.